**Worked example: a correction moves through Anthropic's analytics loop**

Suppose a stakeholder at Anthropic asks the internal Claude analytics agent a question in a channel, reads the answer, and replies, "you're missing the fraud filter." Anthropic's data team described the process that handles such replies in its June 3, 2026 article on self-service data analytics with Claude.

1. **The scan.** A scheduled agent goes through stakeholder channels every few hours looking for correction language, meaning phrases like that reply or "that's the wrong table." The team calls this active correction harvesting and describes it as the part that closes the loop.
2. **The draft.** The scheduled agent writes a one-line fix to the relevant reference doc and opens a pull request (PR) tagged to the domain owner.
3. **The merge.** The fix path is to edit a markdown file, merge, and auto-sync everywhere. The team made it "deliberately boring" so that a domain owner doesn't spend too much time on the task.
4. **The eval.** The same correction feeds back into the offline eval set, the team's collection of question and answer pairs.
5. **The weekly review.** Correction language is also measured passively. The share of responses that use it is one of two production signals tracked continuously; the other is the share of agent queries that resolve through the semantic layer, the governed default path for data questions. A dashboard holding both is reviewed each week alongside the offline pass rate.

The loop belongs to a broader approach. The team says its greatest gains have come from addressing each of three failure modes, by collapsing ambiguity into a single governed answer, making that answer easily discoverable, and flagging when either has gone stale.